**Claude Code rollout: questions developers ask**

**Is Claude Code a kind of autocomplete?**
No, and it is not a chat window either. Claude Code is an AI coding agent. It reads a real codebase and carries tasks through from start to finish, such as debugging, refactors, tests and PRs. To do so it edits files and runs commands, and it asks permission before anything risky.

**Where does my code go?**
The launch announcement in Anthropic's Claude Code communications kit answers this directly. Claude Code runs on your machine and talks straight to Anthropic's API, without third-party servers in the loop.

**Will it change files without telling me?**
According to the same announcement, Claude Code asks before editing files or running commands.

**Are my code and prompts used for training?**
Under an organization's Enterprise agreement, Anthropic does not use that organization's code or prompts to train its models. The kit's announcement links to Data Usage and Security pages for details.

**Do I have to use Claude Desktop?**
The Code tab in Claude Desktop is one option among several. Claude Code also comes as a VS Code extension, a JetBrains plugin and a terminal CLI, and the agent is the same in each.

**Is there any training material?**
A free one-hour course is available at https://anthropic.skilljar.com/claude-code-in-action. The Slack/Teams version of the launch announcement links to it next to the Quickstart and VS Code links.